**Q: If Claude reviews every pull request at the Walk level, I assume human sign-off on PRs goes away?**

No. In Anthropic's article "The path to an AI-native SDLC", Walk is the maturity level where people approve, and in the Deploy stage a code owner approves every PR. A hook also blocks Claude's Bash deploy commands until a release manager approves. Claude takes on other work: it helps diagnose CI (continuous integration) failures and reviews every PR using the team's REVIEW.md. Engineers run a slash command like `/ship` to open a PR and have Claude work on review comments and failed checks. The problems this setup targets are slow CI and more PRs than people can review.